`mongodb-atlas-stream-processing` is a skill included in the MongoDB Atlas (Managed MCP) plugin for Claude. It manages workflows for MongoDB Atlas Stream Processing, abbreviated ASP. Its description lists the work it handles: provisioning workspaces, connections to data sources and sinks, lifecycle operations on processors, diagnostics for debugging, and tier sizing.